Only 14% of biopharma and medtech leaders reported that AI tools were fully implemented in their daily workflows, with a further 40% still working toward that point. In the same group of 280 respondents, 78% expected AI to play a central role in driving major change that year. These figures come from Deloitte's 2026 Life Sciences Outlook, and Anthropic cites them in the foreword of its Claude Science product guide.